Chat and Cowork unified, the new unified Claude experience on Enterprise plans, shows a role list when an Owner or Primary Owner turns it on in an organization that has eligible custom roles. A role is eligible when it has both Chat and code execution selected. Every eligible role starts selected, including roles where the setting had been turned off, so any role that shouldn't have it must be cleared before confirming. Roles without Chat or code execution are grayed out and not selected.